**Is Claude involved in TurboTax somehow? How did customers take to it?**

Intuit TurboTax built an AI financial assistant powered by Claude. Its job is to generate clear and accurate tax explanations, and it does so for millions of customers. On reception, Anthropic's October 30, 2025 article "Building AI agents for financial services" reported that the AI-powered experiences achieved higher customer ratings than the non-Claude experiences of the previous tax season. The comparison is therefore between seasons: Claude-powered experiences against what customers had the season before. Anthropic presented the TurboTax assistant as an example of an agentic implementation improving customer interactions.